**Returning a structured value from a tool in MCP sampling**

A tool result in Model Context Protocol (MCP) sampling can carry a structured value alongside its unstructured content. That value is not limited to objects: arrays, strings, numbers, booleans and null are all allowed. One condition applies when the tool has a `Tool.outputSchema`, in which case the value SHOULD match it. The optional field for this is `structuredContent` on `ToolResultContent`, an interface that protocol version 2026-07-28 deprecated (SEP-2577) while retaining it for twelve months at minimum.